# Migration guide: replacing `user_ids[]` with `updated_at.*` bounds

**Who is affected.** This guide applies to Claude Enterprise integrations that call the Compliance API chat list (`GET /v1/compliance/apps/chats`) with `user_ids[]` and any `updated_at.*` bound in the same request, typically to refresh a legal hold on named custodians. That combination is deprecated and will be rejected with a 400 error after September 22, 2026.

**A fix that does not work.** Swapping the bound for `order_by=updated_at` while keeping `user_ids[]` also fails. User-filtered queries always sort by `created_at`, and asking for the other order returns a 400 error.

**The replacement.** Track changes with the organization-wide walk and filter on your side.

1. Drop `user_ids[]` and set `order_by=updated_at`. This is the recommended export form, since one loop captures new chats, chats with new messages and chats deleted in claude.ai for every user, with no user enumeration beforehand.
2. From each page of results, select the chats that belong to the custodians.
3. Store the `last_id` cursor of the final page and resume from it next time:

```bash
curl --fail-with-body -sS -G \
  "https://api.anthropic.com/v1/compliance/apps/chats" \
  -H "x-api-key: $ANTHROPIC_COMPLIANCE_ACCESS_KEY" \
  -H "anthropic-version: 2026-10-21" \
  --data-urlencode "order_by=updated_at" \
  --data-urlencode "after_id=$SAVED_LAST_ID" \
  --data-urlencode "limit=100"
```

4. Process results idempotently by chat `id`. A chat returns when it receives a message, enters or leaves a project, or is deleted in claude.ai. A rename or similar edit may not bring it back.

**What stays.** The user-filtered listing remains the tool for exports ordered by `created_at`. It takes 1–10 `user_ids[]` values obtained from List organization users, and it accepts `after_id`, `before_id` and `project_ids[]`.